A filled-in `BetaClearToolUses20250919EditParam` shows how the Anthropic Go SDK configures the Claude API's beta clearing of old tool results. In this example `Trigger` is an input-token trigger with value 30000, `Keep` is a tool-uses setting with value 3, and `ClearAtLeast` is an input-token setting with value 5000. The numbers are sample choices. The request also needs the beta `anthropic.AnthropicBetaContextManagement2025_06_27` and is sent with `client.Beta.Messages.New`.

```go
ContextManagement: anthropic.BetaContextManagementConfigParam{
    Edits: []anthropic.BetaContextManagementConfigEditUnionParam{
        {OfClearToolUses20250919: &anthropic.BetaClearToolUses20250919EditParam{
            Trigger:      anthropic.BetaClearToolUses20250919EditTriggerUnionParam{OfInputTokens: &anthropic.BetaInputTokensTriggerParam{Value: 30000}},
            Keep:         anthropic.BetaToolUsesKeepParam{Value: 3},
            ClearAtLeast: anthropic.BetaInputTokensClearAtLeastParam{Value: 5000},
        }},
    },
},
```